**Why a source IP can't identify an Anthropic customer**

Suppose your MCP server accepts any call that arrives from `160.79.104.0/21` or `153.61.208.0/20` and checks nothing else. That test would pass a request sent by a different Anthropic customer just as readily as your own, since the address only shows that the traffic passed through Anthropic. Every customer shares these ranges, which are Anthropic's outbound IP addresses, so the server needs some access control in addition to the IP rule.